**`validate_repository(repository_url=..., ref=...)` in Python**

`client.organization.plugin_marketplaces.validate_repository()` checks marketplace content in a public github.com repository through the Claude Enterprise Plugins API. `repository_url`, the repository's `https://` URL, is required. `ref` is optional and takes a branch name or a full 40-character commit SHA.

```python
client = anthropic.Anthropic()

report = client.organization.plugin_marketplaces.validate_repository(
    repository_url="https://github.com/example-org/claude-plugins",
    ref="release-candidate",
)
```

A missing or `null` `ref` selects the branch that a synchronization would read, which is usually the repository's default branch.